**Q: An old tutorial says code execution on the Claude API has to be unlocked with a beta header. Which header value goes with the 2026 versions?**

None. The three current versions of the code execution tool, `code_execution_20250825`, `code_execution_20260120` and `code_execution_20260521`, all work without an `anthropic-beta` header. You add the tool to your request's `tools` list, as in this Python SDK argument:

```python
tools=[{"type": "code_execution_20260521", "name": "code_execution"}]
```

Every model that supports code execution accepts all three types, though on Claude Haiku 4.5 the two newer ones behave like `code_execution_20250825`. If code you copied from that tutorial still sends a legacy code execution beta header, it isn't broken: those headers remain valid opt-ins.